One cluster at an escape room franchise runs two installs of the stack that connects Claude to internal tools. The original is called `mcp-tunnel`, and the second was named `rooms-tunnel`. Only the second is being removed, and a teammate has copied the standard commands unchanged.

The removal commands for a Claude Enterprise MCP tunnel carry default assumptions. On Helm they use `values.yaml` and the name `mcp-tunnel`. On Docker Compose they run in the install's deployment directory. An install with another install name needs that name in place of `mcp-tunnel` in each of its steps and commands, including related procedures such as printing the certificate authority fingerprint.

As written, the standard scale command targets the original install:

```bash
kubectl -n mcp-tunnel scale deployment/mcp-tunnel --replicas=0
```

For the second install it becomes:

```bash
kubectl -n rooms-tunnel scale deployment/rooms-tunnel --replicas=0
```